**Q: How does the instrument-data-to-allotrope skill tell a Vi-CELL BLU file from a Vi-CELL XR file if I don't say which it is?**

The skill, from the Bio-Research plugin in Anthropic's knowledge-work-plugins repository, attempts to identify the instrument type from the file's contents, and the two Beckman Coulter cell counters have different column headers. A Vi-CELL BLU file is recognized by the headers "Sample ID", "Viable cells (x10^6 cells/mL)" and "Viability (%)", in a CSV with a specific column order. A Vi-CELL XR file is recognized by the headers "Sample", "Total cells/ml" and "Viable cells/ml", and multiple export formats are supported for that model. The skill's reference describes this auto-detection as an attempt at identification.